When an MCP tool's response is meant for a person to read, an epoch timestamp should become something like "2024-01-15 10:30:00 UTC", and a user should appear by display name with the ID in parentheses, for instance "@john.doe (U123456)". Verbose metadata gets dropped: one profile image URL is shown rather than every size. Related details sit together, organized with headers, lists and other formatting. Anthropic's mcp-builder skill gives these as the rules for Markdown-format tool responses in its Python MCP server guide, a file in the anthropics/skills repository.